Signing an organization's members out everywhere is something Anthropic's Python SDK has supported since 2026-11-05. On that date, failures in validating an External Key also received error codes, and ramp limit errors received an error code of their own. These three changes made up the features of version 2.6.0.